**Experienced dev, new to Claude's code execution tool. Our nightly job touches a dataset of about 8 GiB. Will it fit, and can the environment carry over between nights?**

It won't fit in one piece. A code execution container on the Claude API has 5 GiB of disk and 5 GiB of RAM, along with 1 CPU, so an 8 GiB dataset exceeds both the storage and the memory. Trim or split the data before handing it over.

Carrying over does work. Containers persist for 30 days and can be reused across requests: read `container.id` from a response and pass it on subsequent requests, and state such as files stays available. Since persistence lasts 30 days, don't design the job around a single container surviving indefinitely.